An older SDK or `ant` CLI version may not include the beta endpoint that signs a Claude Enterprise member out everywhere. The fallback is a direct HTTP request to the Claude Admin API at `POST /v1/organizations/users/{user_id}/sign_out`. Hand-written requests must opt in to the beta themselves, a step that supporting SDK and CLI versions take automatically. Skipping it gets a 400, and the error message names the missing value. The opt-in is this header, sent every time:

```
anthropic-beta: admin-user-sign-out-2026-10-08
```